**`action: "deny"` is honored despite malformed optional fields**

`"action": "deny"` in an Inference hooks verdict keeps its force when the fields beside it are badly formatted. The verdict is the JSON answer that a Claude Enterprise organization's AI security server gives Anthropic for a governed request. Anthropic handles each optional field separately: a `deny_reason` over 500 characters is truncated, and a `reference_id` that breaks its format (at most 50 characters from `[A-Za-z0-9._:/-]`) is dropped silently. The rejection still takes effect. This applies to a parseable verdict sent with HTTP 200; anything else is a webhook failure.